# Decision Guide: Edit Imports or Alias `httpx` for the `anthropic` Python SDK 1.x

The `anthropic` Python SDK 1.x runs on `httpx2`, a maintained fork of `httpx`. HTTP objects exchanged with the SDK have to come from the new package, and that covers custom transports, auth flows and event hooks as well. A project upgrading from 0.x has two ways to meet the rule.

**Option A: change the imports.** Each module that builds HTTP objects for the SDK, or handles ones that the SDK returns, imports `httpx2` in place of `httpx`. Code that uses `httpx` for unrelated purposes can stay as it is.

**Option B: install the alias.** One call is placed at the top of an application entry point:

```python
import httpx2

httpx2.alias_httpx()
```

**What tips the choice.** Look for tools that work by patching `httpx`. Mocking and recording libraries such as `respx`, `pytest-httpx` and `vcrpy` do so, and so does instrumentation such as OpenTelemetry and Sentry. The alias is what covers these tools once the SDK has moved to `httpx2`, so their presence points toward Option B. A project that has only a handful of SDK-facing imports and none of these tools can take Option A. The decision belongs to the project's owner and is worth stating in the upgrade's description.

**Work that remains under either option:**

- Declare `httpx2>=2.0` as a dependency if the project imports `httpx2` itself. The snippet above does.
- Replace the old names `Transport`, `AsyncTransport` and `ProxiesTypes` with `httpx2` names.
- Remove `httpx-aiohttp` from the project. Running `pip uninstall httpx-aiohttp` clears it from an environment where it is already installed.